**Troubleshooting connector suggestions and prompts in Claude**

Connectors are MCP servers that let Claude work with outside apps. The Connectors Directory is the catalog that lists them.

**Claude suggested a connector I never connected.** This is expected. When a request needs an app or service, Claude can suggest a connector whether it is connected or not.

**I asked for shopping help and no connector came up.** Shopping is the exception to the rule that you don't have to name a connector. Name the one you want in your request.

**A connector in the directory never gets suggested at work.** In chat on Team and Enterprise plans, Claude suggests only from the connectors that your organization has added.

**Claude asks me to pick a connector although one is already connected.** For some connectors, such as those for music, restaurant booking, and rides, Claude can show the options that fit and wait for your choice. It can skip the question if you name the connector, have used it for that kind of request before, or have told Claude to use it. Other connected connectors can be used with no such question.

**Suggestions have stopped.** Open **Settings > Capabilities** on claude.ai or in the Claude desktop app and check the **Connector search** toggle, which is on by default. With it off, Claude doesn't search the directory for suggestions and, in new chats, doesn't ask you to choose a connector. Your connectors remain connected. Switch it on again to get suggestions in new chats.